Sofia selected **Publish** for her translation-glossary plugin, and it still isn't listed. A friend's plugin appeared as soon as he pressed the same button, so she suspects something is broken.

Anthropic applies a publish setting to each plugin in its directory, and the **Auto-publish** row on the plugin's **Overview** tab in the developer portal (claude.ai/directory/manage) says which one. The settings include:

- **The reviewer publishes only the first version**: the developer selects **Publish** for the first version, and a reviewer publishes it.
- **You publish the first version**: the developer selects **Publish**, and the first version goes live.

Sofia's row shows the first setting, so a reviewer still has to act. Under both settings, later versions that pass go live by themselves unless she turns auto-publish off or the plugin is waiting for a reviewer.